**Q: My TRES Finance export queries keep hitting GraphQL variable and argument errors. Is there a known list of fixes?**

The tres-report-create skill in the TRES Finance plugin for Claude Code has an error-to-fix table that, according to its author, covers every failure mode seen against production. Three rows concern GraphQL errors:

- `Variable '$X' of type 'A' used in position expecting type 'B'` means the declared type is wrong. Re-declare `$X` as `B` and re-validate.
- `Unknown argument 'X' on field 'Y'` means this query lacks the filter. Switch to a query that exposes it (often `transaction`) or drop it.
- `Variable '$X' is never used` means a declared variable has no matching argument. Make it a real argument on the query or remove it.